**Q: New to Zoom's API here. How do I see the files Zoom has archived, get some stats on them, and change whether one gets deleted automatically?**

Three Archiving endpoints in the Zoom Meetings API handle this, as listed in the Zoom plugin's Meetings reference in anthropics/knowledge-work-plugins:

```
GET   /archive_files
GET   /archive_files/statistics
PATCH /archive_files/{fileId}
```

The first lists archived files, and its operation ID is `listArchivedFiles`. The second gets archived file statistics, under `getArchivedFileStatistics`. The PATCH request updates an archived file's auto-delete status, under `updateArchivedFile`, and it identifies the file by `fileId`. The base URL is `https://api.zoom.us/v2`. Zoom defines scopes per operation, so check the exact scopes on each Zoom API Hub operation page before implementing.